**`.claude/skills/ship/SKILL.md`**

`.claude/skills/ship/SKILL.md` is the file that Claude Code writes when asked to make a `/ship` skill, a skill being a multi-step prompt made reusable. As soon as the file is written, the `/ship` command is available. No restart is required. The skill also reaches beyond the person who requested it, since it is shared with anyone who clones the repository.